Endpoint detection and response (EDR) support in Claude Cowork lets admins run their organization's EDR sensor inside the virtual machine (VM) on the user's computer. Activity in the VM then reports to the console the security team already uses. The feature is in beta on macOS and Windows. It applies to local sessions, whose code runs in that isolated VM, and it doesn't cover sessions in the cloud. It is part of managing Cowork on Team and Enterprise plans where Chat and Cowork are separate options.